**Least-code way to have long chats summarized automatically?**

*Solo dev here. I'd rather not write a loop or decide when to summarize. Can the Claude API just handle the timing?*

Yes, with compaction at a token threshold, which is in beta. You add one parameter to your ordinary requests to set a trigger, and the Claude API compacts when input tokens reach it. The API makes the timing decision; you only choose the trigger. Afterward, append the response to your history as you normally would. The API drops whatever came before the compaction block, the block that holds the summary. Be aware that the compaction runs inside the request that reaches the threshold, not in the background, and that Anthropic recommends compaction on demand wherever it is available.